**Q: We're rolling out Claude Desktop on our own inference provider through MDM, and we've built some plugins for staff. Do those go inside the configuration profile?**

Organization plugins are delivered next to the profile. For Claude Desktop on third-party inference (3P), push the plugin bundles to the org-plugins directory on each device, alongside the configuration profile that your MDM already deploys. Claude Desktop picks up the plugins the next time it launches, so expect them to appear at that next launch after the bundles arrive. The step is optional: if your organization doesn't distribute plugins, skip it and deploy only the configuration and the app installer.